The Course Quiz that ends AI Fluency for pK–12 Educators on Claude Academy includes student data protection as a topic. Specifically, it covers how an educator protects student data when using AI tools. The subject shares the 8-question quiz with the meaning of AI Fluency, the shortcomings of generative AI, and the 4Ds in school scenarios.